# Pull request comments: a setup script for Docker Compose MCP tunnel hosts

The script under review is meant to rerun setup for a Claude Enterprise MCP tunnel deployed with Docker Compose on a first host and one added host. Research preview tunnels follow this guidance only from release 3.0.0.

```bash
# proposed: run on every host
sudo rm -rf data
docker compose run --rm -T setup
```

**Comment 1, "every host".** Setup belongs on the first host alone. Run on an added host, it can put a second certificate authority (CA) on the tunnel and replace that host's certificate.

**Comment 2, removing `data`.** Drop this line. The setup component writes its CA and the proxy's server certificate into `data/`, and a CA it finds there is kept. The directory can hold a CA already on the tunnel. Helm and Argo CD installs protect the `mcp-tunnel` Secret for the same reason.

**Comment 3, the bare command.** `docker compose run --rm -T setup` is right when setup needs no token, as with your own CA. Otherwise, or whenever you obtained a new setup token, pass it through the `API_TOKEN` environment variable from the deployment directory and paste it at the prompt:

```bash
(
  printf 'Setup token: '; read -rs API_TOKEN; echo
  export API_TOKEN
  docker compose run --rm -T -e API_TOKEN setup </dev/null
)
```

Success shows as a log ending in `init completed successfully`.

**Comment 4, porting it.** The description mentions a Kubernetes version later. With your own CA, Helm runs setup when `--set setup.force=true` follows `-f values.yaml` as you apply the change (failed first installs and failed upgrades have their own handling). Argo CD sets `setup.skip: false`, starts a full sync, and then restores `setup.skip` to `true`.